`otlpAttrMaxChars` (since version 2.31226.0) is the character limit on captured telemetry content in Claude Desktop on 3P (third-party deployments), and a request body that it cuts loses its newest messages. If you capture request and response bodies with the `rawApiBodies` category of `otlpContentCapture` and want them whole, set the key just above your longest body, not at its maximum of 15,000,000. Keep the collector's request size limit at a few times that longest body, since a collector refuses an export over its limit and every event in that export is lost.